**We use an authenticator app with push approvals everywhere. That counts as phishing-resistant MFA for Anthropic's Cyber Verification Program, doesn't it?**

It does not. In Anthropic's Cyber Verification Program (CVP), phishing-resistant multi-factor authentication (MFA) means one of three methods:

- a FIDO2/WebAuthn security key
- a passkey, kept on the device or in a password manager
- a smartcard/PIV

The definition follows the CISA fact sheet "Implementing Phishing-Resistant MFA" and NIST SP 800-63B-4. Authenticator-app codes and push approvals are named explicitly as methods that do not qualify, along with SMS, voice, and emailed codes. The timing depends on your access level: Red Team Access requires phishing-resistant MFA from the time of access, while Defense Access requires it by December 15, 2026.